Samuel is a QA engineer writing unit tests for a content agency's admin panel. One button removes a Skill through the Claude API, and he wants a mocked reply so that the tests do not delete anything real. So far his mock returns an empty body, which is a guess.

A successful call to the Claude API's Delete Skill endpoint, `DELETE /v1/skills/{skill_id}`, comes back with HTTP status 200 and a JSON body. His fixture should look like this:

```json
{
  "id": "skill_01JAbcdefghijklmnopqrstuvw",
  "skill_id": "skill_01JAbcdefghijklmnopqrstuvw",
  "type": "skill_deleted"
}
```

The tests can assert that `type` equals `"skill_deleted"` and that `skill_id` matches the Skill that was requested. The `id` field is deprecated and carries the same value, so assertions belong on `skill_id`. Because the format and length of IDs may change over time, the tests should not depend on the sample ID's shape.